Your AI security server replied, yet Claude Enterprise Inference hooks logged a failure. The HTTP status explains which kind. A redirect or any other code besides 200 is recorded as `DlpWebhookStatusError`, sometimes with the returned code and Anthropic's request body size attached (`HTTP 413` · `1.3 MB` is one such reading). A 200 carrying a body that exceeds 64 KiB or fails to be a valid allow or deny verdict is recorded as `DlpWebhookResponseError`. Outside shadow mode, both push the circuit breaker toward tripping and halting enforcement.